A logistics-training company adds Terraform for Claude Tag, its Claude Enterprise setup in Slack, to a configuration that already has other provider blocks. After the engineer exports the new key as `ANTHROPIC_API_KEY`, the older blocks start authenticating with it.

The Anthropic Terraform provider's `anthropic_beta_claude_tag_*` resources, which call a beta API, manage Claude Tag in Slack for a Claude Enterprise organization. They take an Enterprise Admin API key instead of the credentials that other resources accept. Give them their own configuration, or their own provider block, with `organization_id` pinned to the Claude Enterprise organization.

In a shared configuration, set `profile` in each of the other blocks. A credential named in the block outranks `ANTHROPIC_API_KEY`; without one, those blocks can pick up the Enterprise key.

```hcl
provider "anthropic" {
  profile         = "platform-team"
  organization_id = "00000000-0000-0000-0000-000000000000"
}
```